**Worked example: following one conversation in Claude for Word**

Dana signs in to Claude for Word, the Claude add-in for Microsoft Word, with her Claude account, connected directly to Anthropic. She opens `memo.docx` and asks Claude to tighten section 4.

*What Claude sees.* It reads the open document: text, comments, tracked changes, footnotes, tables, and bookmarks. It accesses only the document open in Word. For highly sensitive or regulated data, the guidance is to follow her organization's data handling policies.

*The next morning.* Dana reopens the Claude pane in `memo.docx`. Her most recent conversation in that document comes back, with a notice saying so. Selecting **New chat** would start a fresh one.

*A copy.* She saves a duplicate in another folder and opens the pane there. This time the pane offers the earlier conversation instead of reopening it, and **Continue** brings it back. A renamed or moved document behaves the same way.

*A second computer.* The conversation is not there. Chat history is stored locally in the browser through IndexedDB and is not synced across devices. On her first machine, reinstalling the add-in or switching to another Claude add-in would leave the history intact. (After the September and October 2026 Microsoft 365 updates on Windows, some users were missing their chat history and uploaded skills in the add-in.)

*Clearing history.* Dana clears chat history from Settings, which she can do at any time. Only the browser copy disappears. Her conversations, the document content Claude read, and any attached files were sent to Anthropic, and the messages and files Anthropic keeps are not deleted by this step.